**Q: Omitly for Claude is just a single slash command, isn't it?**

No. The Omitly plugin's listing in the Claude marketplace shows four items under "What's included", and the `/check` command is only one of them.

The first is the Omitly component itself, which runs on the user's computer. The second is omitly-pre-send, described as the last step before a PDF leaves the firm. The third is omitly-redaction, which checks a local PDF for sensitive content that is still exposed or recoverable and re-checks PDFs that were already "redacted". The fourth is `/check`, a command that checks a local PDF on-device for exposed or recoverable sensitive content before it leaves the machine.